**Counting web searches and web fetches in a Managed Agents session**

How many web searches and web fetches were executed on the server during a Claude Managed Agents (beta) session is recorded on the session object, as totals over every turn. Searches are tallied in `web_search_requests` and fetches in `web_fetch_requests`, both optional int32 numbers. The two counters live in `usage.server_tool_use`, of type `BetaManagedAgentsServerToolUsage`. Expect that object to be missing when server-tool tracking is not yet available for the session, including in a response from `POST /v1/sessions`.